Coffee roasters subscribe to an agent that writes a weekly briefing on green-bean prices. It fills Claude's context window three ways: whole web pages arrive when one table matters, dozens of tool definitions load though few get used, and old tool output piles up.

Each leak has a separate remedy on Claude Platform. Dynamic filtering, offered for both the web search tool and the web fetch tool, has Claude write and run code that filters search results or fetched content before they reach the context window. The tool search tool lets Claude search the tool catalog and load only the definitions it needs. Those two act on what comes in. For material already in a Messages API conversation, context editing clears selected content, such as old tool results or old thinking blocks, as the history grows.